When the API rejects an unexpected non-retryable error, Claude Code retries the turn one time on the fallback model, although auth, rate-limit, request-size and transport errors continue to surface at once. This behavior dates from version 2.1.166, which also extended `--fallback-model` to interactive sessions. For cases where the primary model is overloaded or unavailable, that version let users list as many as three backup models, attempted in sequence, through the `fallbackModel` setting.